Continuity across tool calls in a Claude Managed Agents conversation relayed over MCP does not come from the server, which is stateless. It comes from a single identifier kept on the client side: after `create_session` hands back a `session_id`, the Claude in the chat client carries that value into each subsequent call. This is how state works in Anthropic's TypeScript MCP server quickstart for Managed Agents, located at `managed-agents/mcp-server-typescript` in claude-quickstarts.